**A truncated reply with no tool calls is returned as text**

When an orchestrator response runs out of output tokens but contains no `tool_use` block, Anthropic's Python orchestration mode example for the Claude API hands its concatenated text back to the caller. Tool handling needs two things together: one or more calls, and a stop of `tool_use` or `max_tokens`. A paused response is different, since the conversation is re-sent with the assistant content added. These branches read `stop_reason` (`pause_turn` for the pause), inside a loop bounded by `MAX_MAIN_TURNS`.

```python
for _ in range(MAX_MAIN_TURNS):
    ...
return "(hit the main loop turn limit before finishing)"
```